Turning a skill off would not save the full amount shown beside it in Claude Enterprise analytics, since those requests would have carried a cost anyway. The amounts cover whole requests or messages in which the skill took part and do not isolate what the skill added. For a monthly figure, daily values can be added, or a `starting_date`/`ending_date` request can return the total for the window. This holds for `attributed_list_price` and `estimated_overage_spend` in Get Skill Usage, the beta Claude API endpoint `GET /v1/organizations/analytics/skills` (`read:analytics` scope).